`content_sha256` is the only supported type for the `precondition` that `client.beta.memory_stores.memories.update` accepts. The precondition gives optimistic concurrency on a Claude Managed Agents memory store (public beta, text files that persist across sessions): code reads a memory, modifies it and writes it back without clobbering a concurrent writer. In the Python SDK it is a dictionary holding the type and the hash from the earlier read, where `mem` is the memory that was read:

```python
precondition = {"type": "content_sha256", "content_sha256": mem.content_sha256}
```